**Our browser runs on a remote machine that can't see our app's disk. How would Claude say which file to upload?**

Use `document_ids`. The `file_upload` member of the browser use tool (`browser_toolset_20260801`, member disabled by default) has two ways to identify files, matched to two kinds of deployment.

`paths` are locations on the filesystem of the executor, the code that runs Claude's browser calls. They fit when the executor can read your application's files directly. `document_ids` name files that your application has staged for the browser, and they fit when it can't, as in your setup.

What an identifier means is up to your application. Scope its resolution as you would scope `paths`: an ID should resolve only to a file staged for the current task.